Kuliko AI, a study plugin in the Claude marketplace, is described in its listing as "Built on proven learning science like spaced repetition and active recall." Spaced repetition means reviewing material at intervals over time, and active recall means retrieving information from memory instead of rereading it. The listing sets the product's goal as real understanding rather than memorized answers, and it calls the product "AI designed for mastery—not shortcuts." These are Kuliko's own claims.